Before her first planning session as a new product manager at an education company, Lena wants to gather the right information so that she isn't hunting for answers halfway through.

The `/sprint-planning` skill in Anthropic's product-management plugin (repository anthropics/knowledge-work-plugins) asks for five inputs. The first is the team: who is on it and how available each person is this sprint. The second is the sprint length, in days or weeks. The third is the prioritized backlog, which she can pull from a tracker, paste in or describe. The fourth is carryover, meaning anything unfinished from the last sprint. The fifth is dependencies, meaning anything blocked on other teams. With those five answers ready, Lena can run `/sprint-planning` with a sprint name or date range and work toward a drafted plan.